A startup config check for a karaoke playlist curator should reject any model ID its agent cannot use, and the developer needs an allowlist to compare against. The agent runs on Claude Managed Agents and is followed through the session event stream (beta, header `managed-agents-2026-04-01`), which supports twenty models in five families: three Fable, four Mythos, seven Opus, four Sonnet and two Haiku.

```python
SUPPORTED = {
    # Fable
    "claude-fable-5-2", "claude-fable-5-1", "claude-fable-5",
    # Mythos
    "claude-mythos-5-2", "claude-mythos-5-1", "claude-mythos-5",
    "claude-mythos-preview",
    # Opus
    "claude-opus-5-6", "claude-opus-5-5", "claude-opus-5",
    "claude-opus-4-8", "claude-opus-4-7", "claude-opus-4-6",
    "claude-opus-4-5-20251101",
    # Sonnet
    "claude-sonnet-5-6", "claude-sonnet-5-5", "claude-sonnet-5",
    "claude-sonnet-4-6",
    # Haiku
    "claude-haiku-5-5", "claude-haiku-4-5-20251001",
}
```

Two IDs carry a date suffix, `claude-opus-4-5-20251101` and `claude-haiku-4-5-20251001`, and the allowlist keeps them in that form. The only Sonnet 4 entry is `claude-sonnet-4-6`.